**Claude Tag API: plan, beta header and the claude.ai alternative**

The Claude Tag API is a beta feature that only Claude Enterprise organizations can use. Its beta header is:

```text
experimental-claude-tag-2026-10-21
```

It exposes six settings: `enabled`, `instructions`, `model`, `environment_id`, `guest_policy` and `reply_mode`. An organization owner can change the same six in Claude Tag settings in claude.ai, found at Organization settings > Claude Tag.